In a one-to-one DM with Claude in Claude Tag, the Google connector that applies is the member's personal claude.ai connector. Inside a channel, Claude can draw on that personal connector under two conditions: the task is that member's own, and the member has given permission first. The admin-added connection to Drive, Calendar, and Gmail is a different thing. That one is the Claude Tag Google connector, which calls Google's HTTP APIs and stands apart from members' personal connectors.